A bioinformatics core manager named Tomás looks after a shared analysis server. Two researchers told him that the same single-cell script behaved differently for each of them, and he needed a quick way to see what software each one actually had installed.

The scvi-tools troubleshooting guide in Anthropic's bio-research plugin has a short check for this. It imports four packages (`scvi`, `scanpy` under the alias `sc`, `anndata` and `torch`) and prints the `__version__` attribute of each:

```python
import scvi
import scanpy as sc
import anndata
import torch

print(f"scvi-tools: {scvi.__version__}")
print(f"scanpy: {sc.__version__}")
print(f"anndata: {anndata.__version__}")
print(f"torch: {torch.__version__}")
```

Tomás asked both researchers to run it and send him the four lines of output. The scvi-tools line tells him whether someone is on 0.x or 1.x, which matters because the data setup call differs between those two APIs.